A cold prompt cache and lost reasoning are the risks of handing one Claude API conversation from one model to another. The cache starts over after the change. Earlier reasoning drops out in cases where the incoming model is unable to read the thinking blocks its predecessor produced. Routing designs that move a single conversation among models take on these penalties too. Changing models at conversation boundaries avoids them, so a cost-driven swap should happen there and not as a mid-conversation model switch.